**`project` and `workspace_id` constructor values**

`project` and `workspace_id` are the constructor values that set the Google Cloud project ID and Anthropic workspace ID in the Python and Ruby clients for Claude Models on Google Cloud (Anthropic managed). TypeScript and PHP call them `project` and `workspaceId`, and Go uses `Project` and `WorkspaceID`. In these beta clients, a value given to the constructor takes precedence over environment variables such as `ANTHROPIC_GOOGLE_CLOUD_PROJECT`.

```python
from anthropic import AnthropicGoogleCloud

client = AnthropicGoogleCloud(project="my-project", workspace_id="wrkspc_...")
```